**Q: I'm writing my first interactive slash command for Claude Code. What separates a well-written prompt to the user from a bad one?**

The command-development skill in the plugin-dev plugin (anthropics/claude-plugins-official) answers this in its interactive-commands reference, which covers AskUserQuestion, the tool a command uses to put choices to the user. Its good example has a full question, a clear header (the short label) and descriptive options:

```markdown
Question: "Which database should we use for this project?"
Header: "Database"
Options:
  - PostgreSQL (Relational, ACID compliant, best for complex queries)
  - MongoDB (Document store, flexible schema, best for rapid iteration)
  - Redis (In-memory, fast, best for caching and sessions)
```

The poor example fails on all three counts. "Database?" is too vague as a question, "DB" is an unclear abbreviation for a header, and options named "Option 1" and "Option 2" describe nothing.